**Claude on my Android phone just writes the text in chat and never offers to open WhatsApp or my calendar. How do I get it to?**

Claude for Android normally shows a card or prompt when it decides that one of your phone's apps would help, and this works on all Claude plans. When no card shows up, try three things. First, confirm that you have the newest release of Claude for Android installed. Second, make the action explicit in your request: say that you want to send a message, create an event or set a timer, as in "Draft a message to my study group about canceling tonight's session." Third, restart Claude for Android and ask again.